**Checking a key config from the terminal**

Priya is on call for a media startup and has only a shell open. A teammate asks which encryption key configuration sits behind a certain ID in their Anthropic organization, and she doesn't want to write a script for a single lookup.

A curl call to the Claude API's Get External Key endpoint is enough. It retrieves one CMEK external key config from the caller's organization. Priya stores the config's ID in `EXTERNAL_KEY_ID` and her API key in `ANTHROPIC_API_KEY`, then runs:

```bash
curl https://api.anthropic.com/v1/organizations/external_keys/$EXTERNAL_KEY_ID \
    -H 'anthropic-version: 2026-10-21' \
    -H "Authorization: Bearer $ANTHROPIC_API_KEY"
```

The ID goes in the URL path, and the API key travels as a bearer token in the `Authorization` header. A 200 response contains the config as an `ExternalKey` object in JSON.